A podcast studio is building a fact-checking helper that lets Claude look things up online, and the producer asks which items will appear on the bill. On the Claude API this is tool use (also called function calling), and a tool use request is priced on three components.

The first is the total input tokens sent to the model, including everything in the `tools` parameter. The second is the output tokens that the model generates. The third applies only to server-side tools, which run on Anthropic's infrastructure: they carry additional usage-based pricing. Web search, for example, charges per search performed.

This Python request can involve all three:

```python
client = anthropic.Anthropic()
response = client.messages.create(
    model="claude-opus-5-6",
    max_tokens=4096,
    tools=[{"type": "web_search_20260209", "name": "web_search"}],
    messages=[{"role": "user", "content": "Check the launch date our guest mentioned for the Mars rover."}],
)
```